**Briefing: what the `openshell-policy` proof shows and where it stops**

*Subject.* The `openshell-policy` quickstart (anthropics/claude-quickstarts) compares each NVIDIA OpenShell sandbox's network policy with a ceiling, the signed file that sets the most access a kind of Claude Managed Agent may hold.

*When it runs.* A sandbox gets no worker until its policy is proved to allow nothing beyond the ceiling. The proof is applied to the starting file before the sandbox exists, to what the gateway made of that file after creation, and to whatever the policy has become each time the sandbox is reused. CI runs the same proof on every policy change.

*Who decides.* The quickstart's `agentpolicy` tool runs the proof, and OpenShell's own `openshell-prover` gives the verdict. That prover is a solver that reasons over both policies, so its answer covers every request the policy could allow, including ones no test author imagined.

*First limit: the host.* A proof compares two files. Whether the sandbox then enforces the result depends on where it runs. Behind an egress proxy that intercepts TLS, for example, OpenShell sees no requests, and method and path limits go unenforced. `make enforce-check` exists for this. It starts one throwaway sandbox, sends a read, a write, a request to another host and a request from another program, and looks for OpenShell's own decision on each.

*Second limit: the ceiling itself.* The README calls the ceiling the security boundary in both the Discover (staging) and Run (production) phases. Growing, promoting and shrinking a policy track real use and so narrow what an accident can reach, but an agent turned against you can request anything inside the ceiling and be given it. Its guidance is to sign only what you would accept an agent holding entirely, and to read the threat model in `ARCHITECTURE.md` first.